Explicit engagement from the user has to come before the final text of a DMCA §512(g)(3) counter-notice is written out. What the user engages with is the loud gate, a set of warnings and confirmations covering the sworn statement, consent to federal jurisdiction and attorney review. The rule is an instruction given to Claude by the ip-legal plugin's takedown skill in counter mode, which Anthropic publishes in its claude-for-legal repository.